**Q: Switched Claude models mid-conversation and got a 400 that names a `thinking` field. Is this the thinking-block binding check rejecting my old blocks?**

No. A 400 whose text names the field comes from request validation on the Claude API: the target model rejects the `thinking` configuration you sent. It is not a binding failure. When a model cannot read another model's thinking block, the API drops that block and does not reject the request, even with `prefix_mismatch_behavior` set to `"error"`. So do not strip blocks or rewrite the history to clear this error. Keep the same `messages`, and choose a `thinking` setting and message shapes that each model in your route accepts.